Consider a support bot that should answer in French from the customer's first question onward. Opening the Claude Messages API `messages` array with a system entry that holds this text is not allowed. The instruction goes in the request's top-level `system` field:

```json
{
  "system": "Answer in French.",
  "messages": [
    {"role": "user", "content": "Where is my order?"}
  ]
}
```

Only later instructions suit a mid-conversation system message, the `role: "system"` entry that select models accept inside `messages`, and one with content can never be the first entry.